# Worked example: a Node.js client for Zoom WebSocket events

The `setup-zoom-websockets` skill in the partner-built Zoom plugin for Claude (Anthropic's knowledge-work-plugins repository) includes a Node.js client that uses `axios` for the token request and `ws` for the socket.

The first function obtains a Server-to-Server OAuth token. It base64-encodes the client ID and secret for a Basic header, posts the form-encoded `account_credentials` grant with the account ID, and returns `access_token`.

```javascript
const WebSocket = require('ws');
const axios = require('axios');

async function getAccessToken() {
  const credentials = Buffer.from(`${CLIENT_ID}:${CLIENT_SECRET}`).toString('base64');
  const response = await axios.post(
    'https://zoom.us/oauth/token',
    new URLSearchParams({
      grant_type: 'account_credentials',
      account_id: ACCOUNT_ID
    }),
    {
      headers: {
        'Authorization': `Basic ${credentials}`,
        'Content-Type': 'application/x-www-form-urlencoded'
      }
    }
  );
  return response.data.access_token;
}
```

Inside the async `connectWebSocket` function, the token goes into the `wss://ws.zoom.us/ws` URL beside the subscription ID. That URL comes from the subscription settings. An abridged version follows.

```javascript
const accessToken = await getAccessToken();
const wsUrl = `wss://ws.zoom.us/ws?subscriptionId=${SUBSCRIPTION_ID}&access_token=${accessToken}`;
const ws = new WebSocket(wsUrl);

ws.on('message', (data) => {
  const event = JSON.parse(data);
  switch (event.event) {
    case 'meeting.participant_joined':
      console.log(`Participant joined: ${event.payload.object.participant.user_name}`);
      break;
  }
});
```

Each message is parsed as JSON, and the `switch` branches on the event name. For a participant joining, the name sits at `event.payload.object.participant.user_name`. The full client also has cases for `meeting.started` and `meeting.ended`, and it registers handlers for `open`, `close` and `error`, with a comment marking `close` as the place to implement reconnection logic.

The skill lists four more common meeting events: `meeting.created` when a meeting is scheduled, `meeting.updated` when its settings change, `meeting.deleted`, and `meeting.participant_left`.